Priya has spent months tuning another coding agent, Codex, and she is now trying Claude Code. She has started retyping her setup by hand and would prefer to carry it over.

Claude Code has a command for this move. `claude import [source]` opens an interactive session that runs the `/import` command, which brings configuration from other coding agents into Claude Code. It takes the same `--dry-run` and `--yes` options that `/import` accepts:

```bash
claude import codex --dry-run
```

Priya should check three conditions first. The command needs Claude Code v2.1.213 or later. It is not offered on Amazon Bedrock, Google Cloud's Agent Platform, Microsoft Foundry, or Claude Platform on AWS. It also becomes unavailable if feature-flag fetching has been turned off.